**`memorySyncIntervalMs: 10_000` and its Python and Go counterparts**

`memorySyncIntervalMs: 10_000` with `memorySyncDeletions: "log_only"` makes a TypeScript `EnvironmentWorker` for self-hosted Claude Managed Agents (beta) use a 10-second memory sync interval and log deletions from the memory store without performing them. Python states the interval in seconds and Go as a duration, with a constant for the deletion mode.

```typescript
new EnvironmentWorker({ client, environmentId, environmentKey, workdir: "/workspace",
  memorySyncIntervalMs: 10_000, memorySyncDeletions: "log_only" })
```

```python
EnvironmentWorker(client, environment_id=environment_id, environment_key=environment_key,
                  workdir="/workspace", memory_sync_interval=10, memory_sync_deletions="log_only")
```

```go
environments.EnvironmentWorkerOptions{
    // other options omitted
    MemorySyncInterval:  10 * time.Second,
    MemorySyncDeletions: environments.MemorySyncDeletionsLogOnly,
}
```